**Q: I keep seeing `annotations={...}` with the contents elided in FastMCP snippets, and I'd love to see one filled in. What does a read-only search tool actually put there?**

The complete example in Anthropic's mcp-builder Python guide (anthropics/skills repository) spells it out when registering its user search tool with the `@mcp.tool` decorator:

```python
@mcp.tool(
    name="example_search_users",
    annotations={
        "title": "Search Example Users",
        "readOnlyHint": True,
        "destructiveHint": False,
        "idempotentHint": True,
        "openWorldHint": True
    }
)
async def example_search_users(params: UserSearchInput) -> str:
```

There are five annotations: a `title` string and four boolean hints. For this tool, `readOnlyHint`, `idempotentHint` and `openWorldHint` are `True`, while `destructiveHint` is `False`. The function itself is an `async def` with a single argument, `params`, typed as the Pydantic input model `UserSearchInput`, and it returns `str`.